A university lecturer is arranging two trips, a quick weekend in a city and a lavish honeymoon, and the many hotel brands under the Accor name mean little to him. He wants to know which ones suit which trip.

The Claude marketplace listing for ALL Accor, a plugin for searching and booking Accor hotels, sorts brands by type of stay. It names ibis and ibis Styles for a practical city break, and Novotel and Mercure for a comfortable stay. For a lifestyle experience it gives Mama Shelter, JO&JOE, Tribe and 25hours. Under a luxury escape it lists Sofitel, Fairmont, Raffles, Orient Express and Banyan Tree. By that grouping, the lecturer's weekend points to ibis or ibis Styles, and the honeymoon to one of the five luxury brands.